A fourfold price gap separates two current Claude models that share a 1M context window, a 128K synchronous output limit and adaptive thinking that is always on. The cheaper one, at $2 / $10 per million input / output tokens, knows the most through October 2026 and uses `medium` as its default effort on the Claude API: Claude Sonnet 5.6. The one at $8 / $40, with `high` default effort and a June 2026 knowledge cutoff, is Claude Fable 5.2.